**Q: My feature branch has six commits on it. I assume the PR description from `/commit-push-pr` will only cover the last one, so I'll have to fill in the rest by hand?**

That assumption is mistaken. The `/commit-push-pr` command in Anthropic's Commit Commands Plugin for Claude Code analyzes all commits in the branch, not just the latest, so all six feed into the pull request (PR) description. The description it writes has three parts: a summary of changes in 1-3 bullet points, a test plan checklist, and Claude Code attribution. The summary stays within that range of one to three bullets, drawn from the full branch history. The plugin's README still advises reviewing the description and editing it if needed.